**Q: I'm new to Claude Tag and a bit puzzled. How can a brand-new incident channel know anything about our team when nobody has talked to Claude in it yet?**

It comes down to where the notes are saved. Claude Tag (@Claude in Slack) keeps notes that it rereads at the start of every conversation. There is one set per channel and one shared set for the whole workspace. When a team runs `oncall-init`, the setup skill of the claude-tag-oncall plugin, the result is saved into the shared set instead of one channel's notes. Every channel therefore starts from that oncall memory, and this includes incident channels that were only just created.